Reviewing a data pipeline, Sofia worries about a list in which someone left out a comma between two numbers. She wants to be sure that the partial JSON parser vendored in the Anthropic SDK for TypeScript won't quietly accept the list with its two values run together.

Her test input is this:

```
[12 3]
```

The answer is in the `generate` function of `parser.ts`, one of the places where the SDK's copy differs from the npm package `partial-json-parser`. `generate` keeps adjacent scalars apart. Scalars are single values such as numbers, and here `12` and `3` sit next to each other with no comma. Because they stay separate, input such as `[12 3]` still fails `JSON.parse`.

Sofia writes her test to expect a failure for this input, not a parsed list.